An app for reporting potholes receives pictures from several places. Some are snapped on a phone, some already sit on a public web page, and one reference photo is needed again and again. Its developer wonders whether each kind needs separate handling.

The Claude API takes all of them as `image` content blocks in a message. Only the block's `source` changes, and it has three possible types:

- `base64`: the encoded image is embedded in the request body, which suits the phone snapshot.
- `url`: a reference to an image hosted online, which suits the web photo.
- `file`: a `file_id` returned by the Files API, where an image is uploaded once and referenced many times, which suits the reference photo.

Amazon Bedrock and Claude Models on Google Cloud (Google managed) accept `base64` alone, so there the app would encode every picture.